**I just got added to a channel that has Claude Tag. Is there a special syntax or a separate app I need to learn?**

You work with Claude Tag inside your team's channels and threads, and you write to it the way you would write to a teammate. The place to use it is the conversation your team is already having, and the style is the same ordinary writing you use with coworkers. If you would send a colleague a message explaining what you need done, send Claude Tag that kind of message in the relevant channel or thread. Your team's workspace does need Claude Tag installed, and you need access to it in that channel.